`data_refreshed_at` works as a watermark in `GET /v1/organizations/analytics/usage_report`, the legacy Claude API usage report for Claude Enterprise organizations (scope `read:analytics`). Time buckets beyond it are incomplete. For stable results, set `ending_at`, the exclusive end of the range, to that value or earlier. Data is typically refreshed every 4 hours. The request below suits a `data_refreshed_at` of 2026-09-08T00:00:00Z or later:

```bash
curl -G https://api.anthropic.com/v1/organizations/analytics/usage_report \
    -H 'anthropic-version: 2026-10-21' \
    -H "Authorization: Bearer $ANTHROPIC_API_KEY" \
    -d 'starting_at=2026-09-01T00:00:00Z' \
    -d 'ending_at=2026-09-08T00:00:00Z'
```